**Q: For a while my code let the Read tool open PDF pages and then picked the page images up from `file.outputDir` once the call was done. Is that still the way to do it in the Claude Agent SDK for TypeScript?**

No. Version 0.3.335 of the SDK changed the Read tool's PDF page results, and reading the images from `file.outputDir` afterwards is no longer the way to get them. You have two choices:

1. Read the page images from the call's `tool_result`.
2. Read them in a `PostToolUse` hook, which runs after the tool, provided it is a hook that the call waits for.

The condition in the second choice matters: a hook that the call does not wait for doesn't qualify.